**It is in the list, but nothing lets me delete it**

A warehouse planner finds a Claude button in Outlook that he never added. He opens Manage your apps in Outlook on the web, locates Claude, and sees no way to get rid of it.

The button belongs to Claude for Outlook, an add-in that organization admins can deploy to the whole organization or to specific people through the Microsoft 365 Admin Center. When there is no option to remove it, the administrator manages the add-in, and the planner's step is to ask that administrator to remove it.

Normally, Outlook on the web and Outlook on Windows offer More options, then Remove, beside Claude under Manage your apps. Outlook on Mac users remove it in the Add-Ins for Outlook dialog, opened in a browser. A missing option in either place means the same thing.